**Q: Every citation from the ai-governance-legal plugin comes back marked unverified. I'm guessing it's because I never connected a research tool?**

That matches how the plugin is described. Its cold-start-interview skill, in the anthropics/claude-for-legal repository, advises connecting a research tool before your first use case triage. Without one, the plugin flags every citation as unverified. With one connected, it verifies citations against a current database. How you connect depends on where you work: in Cowork, go to Settings → Connectors, and in Claude Code, authorize the tool when a skill prompts you.